**A pairing session: three jobs, one API key**

Priya and Tomás were debugging a build job whose Create a version upload to the Claude Plugins API had returned a `502`. The job had recorded the plugin's `latest_version_id` before uploading, and the version list now showed two newer versions.

**Tomás:** Both show `created_by` as an `api_actor` with our `api_key_id`. I matched the ID against last week's upload from the same key. So both are ours?

**Priya:** That is the ownership test, but three jobs share this key. It tells us the key, and we need the run. When runs share a key, or when you don't know the ID, you also compare `release_notes` with what you uploaded.

**Tomás:** One says "build 412", which is what my job sent. The other is `null`.

**Priya:** A `null` value counts as not yours, and so does any version you can't place for another reason. The match only works because each build gets its own `release_notes` value.

**Tomás:** Then build 412 was stored despite the `502`. Should I upload again to be safe?

**Priya:** No. One of the newer versions is yours, so you go on with it. Another upload would store a copy.

**Tomás:** And if this had been a plugin create?

**Priya:** You would read `release_notes` on the version that the plugin's `latest_version_id` names.

**Tomás:** Suppose members say the skills don't work.

**Priya:** A failed upload can be stored without its skills being registered with claude.ai, and no field shows that. Follow the `registration_pending` troubleshooting steps, which start by ruling out the version's content scan and the plugin's installation settings.